**We're burning tokens on both tool definitions and tool results across many MCP servers. Do I have to choose between tool search and code mode?**

No, the two MCP client patterns work well together. Progressive discovery keeps tool definitions out of context until they're needed, using a lightweight meta-tool such as `search_tools`. Programmatic tool calling (code mode) has the model write code that calls tools in a sandbox, so only the final output returns.

Combined, the model uses discovery tools to find the tools it needs, loads their schemas, and writes one script that calls several tools in a single execution pass. This minimizes the token cost of definitions and of results. Programmatic tool calling does require your client to implement a sandbox environment.